Core claim, key voices, points of agreement and blind spots: those four items filled the expanded cluster panel when Claude mapped twenty papers on AI in K-12 for a grad student. The papers fell into five groups, namely Student agency, Critical & equity, AI literacy, Assessment & analytics, and AI-powered pedagogy, with tension lines showing where the groups disagreed. The case is Claude Academy's worked example of mapping a literature review mid-conversation.